`type: cloud` is the environment type in Claude Managed Agents (beta) that configures cloud sandboxes for sessions. An environment is the sandbox configuration where an agent runs, and in the Python SDK the type is written as `"type": "cloud"` inside the `config` passed at creation. Running sandboxes on your own infrastructure is a separate option, called self-hosted sandboxes.